**Could someone show me a quick Python script that prints all the webhook endpoints our organization has registered with Anthropic?**

Use the beta organization namespace in the Anthropic Python SDK. Put an Admin API key in the `ANTHROPIC_API_KEY` environment variable, then run:

```python
import anthropic

client = anthropic.Anthropic()

endpoints = client.beta.organization.webhooks.list()

for endpoint in endpoints:
    print(f"{endpoint.id}: {endpoint.url} ({endpoint.state})")
```

Each line shows the endpoint's ID, the URL that Anthropic sends events to, and whether it is `enabled` or `disabled`. Organization webhooks are a Claude API beta that requires the `anthropic-beta: webhooks-2026-10-07` header, but the SDK sends it for you, so the script doesn't set it.